Kenji, a junior analyst, is reviewing prep for a household with private fund commitments. He asks what the quick look at those investments collects, and whether it is limited to the last quarter like the rest of the review.

It is not limited that way. In the pre-meeting skill of Anthropic's Claude for Financial Advisors plugin, the held-away alts read queries a connected alternative-investments platform such as CAIS, iCapital or Addepar. It has no review window, since it reads holdings as they stand.

Its schema, the set of fields the read fills, has three entries:

1. How many alternative investment positions are held for the household.
2. The platform's own total value for them, with the as-of date of each figure.
3. Upcoming capital calls, each with its amount and due date.